`workflow_run.created`, each thread's first `agent.thread_message_received` event, and the `system` of every workflow-defined agent are free to inspect in a Claude Managed Agents (beta) dynamic workflow run, in the sense that reading them takes no paid turn. The first lists the run's phases. The second is the initial input that a thread received. The third is the system prompt the workflow wrote for an agent it defined. Combined, they reveal the division of labor and each thread's starting instructions, so it is wrong to say that the events cannot show those things.